**Redeeming a message thread's fallback credit token**

A message-thread token in Claude's fallback credit beta is single-use, and a continue request on the thread can't redeem it. The retry has to create a thread or use no thread. It must also send the whole conversation, along with the `system` and `tools` that were in effect at the refusal. A failure such as a timeout can consume the token without any notice. Once a single-use token can't be used, the retry gets a 400 error or the reason `expired`.